**Q: Does the way to disable Anthropic's human review change depending on whether I go direct or through AWS or Google Cloud?**

It does. Anthropic Human Review, in which a small Anthropic team can review what automated safety monitoring finds, has two off routes, and only one is open everywhere.

On Claude Platform itself, Enterprise Data Controls (in beta) lets you turn the review off while staying on Anthropic-managed storage. Using Enterprise Frontier Safeguards (EFS), which lets you bring your own storage and do your own review, also leaves it off.

On Claude Platform on AWS and on Claude Models on Google Cloud (Anthropic managed), EFS is the only way. A plan to keep a workspace outside EFS and simply flip the setting won't carry over to those two platforms.